Shipment exceptions at a freight brokerage are handled by agents that the team runs through Amazon Bedrock. Its engineer is moving their setup into Terraform and wants the shortest provider block that works, since the team has never created a named Bedrock project.

For Claude Managed Agents on Amazon Bedrock, the Anthropic Terraform provider requires three arguments: `platform = "bedrock"`, `aws_region` and `aws_account_id`. The region can't be picked freely, because it has to be one of the AWS regions where Claude Managed Agents is available.

```hcl
provider "anthropic" {
  platform       = "bedrock"
  aws_region     = "us-east-1"
  aws_account_id = "123456789012"
}
```

A fourth argument, `workspace_id`, is optional on this platform. It names the Amazon Bedrock project and defaults to `default`. If the brokerage later works in a specific project, the engineer adds a line such as `workspace_id = "proj_01AbCdEf23GhIj"`. The AWS account itself needs to be set up for Claude Managed Agents first.